Priyanka leads a mobile team whose pull requests sit open for days because nobody can tell whose sign-off is still missing. She keeps a shared spreadsheet of outstanding reviewers, and it is out of date by lunchtime.

Claude Approvals replaces that spreadsheet. It is a check on GitHub pull requests that reports who still has to approve, so the answer sits on the pull request itself. The rules for who must approve come from a policy file that Priyanka commits at `.claude/approvals.yml` in the repository's root, on the default branch.

Her setup needs a Claude organization that qualifies, usage credits for the model runs that a policy starts, and the Claude GitHub App installed on the repository and linked to that organization. Claude Approvals can start billing once the policy file is on the default branch.